A self-hosted Claude apps gateway provides remote managed-settings delivery for Claude Code deployments on Amazon Bedrock, Google Cloud's Agent Platform, Microsoft Foundry and Claude Platform on AWS. It is the equivalent of server-managed settings: clients signed in to the gateway fetch managed settings from it rather than from `api.anthropic.com`. Startup failure works differently, because a client that can't reach the gateway exits with an error instead of falling back to cached settings. The hourly background refresh is fail-open on both channels.